An agent asked for VBtn props could guess from what it learned before its training cutoff, or it could look up the current Vuetify API. The same choice arises when installing a Vite/Nuxt app the documented way, migrating a v3 project, or checking for an existing v0 (Vuetify0) selection/form primitive before inventing one. For these cases, the Claude marketplace listing recommends Vuetify MCP, the official hosted Model Context Protocol server for the Vuetify ecosystem.